Provisioning a new Zoom account and immediately scheduling a meeting for it depends on order: the user is created via Zoom's REST API first, activation comes second, and the meeting comes last. Getting this right means knowing the states a user passes through and sequencing the calls properly. Anthropic's GitHub repository anthropics/knowledge-work-plugins documents this pattern in its Zoom plugin for Claude (directory `partner-built/zoom-plugin`), in the use-case guide titled "User and Meeting Creation Chain".